**Claude Approvals: what the check does**

Claude Approvals adds a check to each GitHub pull request that it evaluates. The check reports who has to approve the pull request, and it takes that answer from a policy, which is a file stored in the repository. Adding the check doesn't stop merges by itself. It blocks a merge only on branches where an administrator has made it a required check in GitHub, and the repository's GitHub branch rules decide what merges.